Looking at several saved versions of one document, a technical writer who maintains her team's Terraform cannot tell which version is current. She searches each one for a "latest" marker and finds none.

No such marker exists: memory versions have no flag that marks the latest one. In the Anthropic Terraform provider (public beta), the `anthropic_beta_bedrock_memory` data source represents a memory, a text document at a path inside a memory store. Its read-only `memory_version_id` attribute is the ID of the memory version that holds the memory's current content, in the form `memver_...`. She reads the memory and compares each version's ID with that attribute. The version whose ID matches holds the current text.

```hcl
data "anthropic_beta_bedrock_memory" "handbook" {
  memory_store_id = "memstore_..."
  memory_id       = "mem_..."
}
```